**Q: I'm setting up the Claude for Financial Advisors plugin, and our firm doesn't use BlackRock Advisor Center. Where would the portfolio review get a model portfolio to compare a client against?**

It would come from you. In Step 3 (Model-Portfolio Mapping), the `portfolio-rebalance-review` skill in Anthropic's plugin tells Claude to take the model lineup and the chosen model's holdings from BlackRock Advisor Center when that system is connected. Without the connection, Claude works from the model definition the advisor supplies. If you supply none, Claude says so and skips the mapping. The skill does not let it score the client's holdings against an assumed model.